# Change request: federate the new staging clusters to the Claude API

**Summary.** Two staging environments need Claude API access through Workload Identity Federation, in which a workload's signed JWT is exchanged for a short-lived Anthropic token. Production EKS already has a federation issuer (`fdis_...`), the Claude Console resource that registers an OIDC provider. Issuers are typically registered one per environment, so this request adds two.

**What each issuer needs.** There are two settings. The issuer URL must be the exact `iss` value in that provider's JWTs. The JWKS source determines how Anthropic obtains the public keys that verify signatures.

| Environment | Issuer URL | JWKS source | Reason |
|---|---|---|---|
| Staging EKS | Its `iss`, shaped like `https://oidc.eks.us-west-2.amazonaws.com/id/EXAMPLE` | `discovery` | It serves `/.well-known/openid-configuration` at the issuer URL; this is the default |
| Private Kubernetes | Its `iss`, an internal hostname | `inline` | It is unreachable from the public internet, so the key set is uploaded |

**Alternative considered.** The third source, `explicit_url`, points straight at a JWKS endpoint. It was rejected for the private cluster because Anthropic would fetch that endpoint, and fetched URLs must be `https`, on port 443, with a public DNS hostname that resolves to public IP addresses. An IP literal would be refused too. The cluster has no such endpoint.

**Why the internal hostname is acceptable.** Those constraints cover only URLs that Anthropic fetches. With `inline` (and likewise with `explicit_url`), `issuer_url` is compared as a string.

**Remaining work.** An issuer alone lets no workload federate. Each environment also needs a federation rule (`fdrl_...`) describing the expected claims and a service account (`svac_...`) for the minted token to act as. All three resources must be in place first.